**Is there a prompt trick that makes an agent on the Claude API stop dawdling?**

*My research agent keeps running one more search long after it has the answer. Is there anything simple I can try?*

Anthropic measured a technique on Claude Opus 5.5 called showing the model elapsed time. It has two parts. One is a clock, a short text marker added before every request that tells the agent how many seconds have passed. The other is a single sentence saying that time matters:

```text
Time matters here: do not spend time that can be avoided, and the earlier a correct result is obtained, the better.
```

The measured runs used that exact wording, and they applied the sentence and the clock together. Treat the technique as a tradeoff, because it exchanges some score for lower time and cost.